**Q: I figured the recalculation check in Anthropic's xlsx skill catches any broken formula syntax. If it passes, Excel will open my file cleanly, won't it?**

Not always. The check, run through `scripts/recalc.py`, has LibreOffice compute the workbook's formulas, and it catches some syntax mistakes while missing others. Anthropic's xlsx skill notes that a formula missing a closing `)` is reported as `unbalanced brackets`.

A call with too few arguments gets through unreported. The skill's example is this:

```
=ROUND(A1)
```

LibreOffice returns a value for that formula, so the check has nothing to flag, yet Excel may offer to repair the file when it opens it.